**Q: Aren't "concise" and "readable" the same goal? Fewer words from Claude Fable 5 should mean easier reading.**

They differ, and a good brevity prompt for Claude Fable 5 ranks readability higher. Text squeezed into fragments, abbreviations, jargon or arrow chains is short, but the prompt rules that style out. Shortness should come from selection: leave out whatever wouldn't alter what the reader does next. You can say it this way:

```text
Being readable and being concise are different things, and readability matters more.

The way to keep output short is to be selective about what you include (drop details that don't change what the reader would do next), not to compress the writing into fragments, abbreviations, arrow chains like A → B → fails, or jargon.
```